**Making custom tool events include their evaluated permission**

Code that handles custom tool calls may read the evaluated permission from each `agent.custom_tool_use` event. In the Claude Managed Agents beta on Amazon Bedrock, that value, `evaluated_permission`, is left out if none of the custom tools carries a policy. To avoid the omission, give one or more of your custom tools a `permission_policy`, which Java and PHP call `permissionPolicy` and C# and Go call `PermissionPolicy`.